**Only one picker entry and no 1M label after setting prefer1m. Is it broken?**

*I administer Claude Desktop on third-party (3P) with an LLM gateway. The entry's `name` matches the model ID, and I set `prefer1m`, yet the model picker lists the model once with no **1M context window** label. Did I misconfigure it?*

What you see is the expected result. With `prefer1m` set, a model whose `name` matches gets a single entry in the picker, and that entry carries no **1M context window** label. `modelPrefer1mContext` has the same effect on the picker. A missing label under either setting is therefore not a sign of a mismatch by itself. A real mismatch is a `name` that differs from the exact ID your gateway's `/v1/models` endpoint returns, which stops `supports1m` from taking effect.